While drawing up an inventory of his storage bucket, a developer at a recipe-publishing platform labels every file "encrypted with our key." The platform resells a Claude writing assistant to food magazines from Google Cloud, and the label is wrong for some of those files.

With Enterprise Frontier Safeguards (EFS), a beta feature that Google Cloud calls Preview, a bucket created with `contents = "records_transcripts_cases"` holds three kinds of data:

- Records, which are encrypted copies of prompts and responses.
- Safety Cases.
- Readable text copies of flagged prompts and responses.

The platform's own encryption key, which is optional, controls access to the encrypted records: disabling it cuts off access to them and also stops end customers' requests. That key doesn't protect the readable text copies or the Safety Cases. Both use the bucket's own encryption, and his inventory should list them that way.